**Fitting custom status text to the terminal width**

Marta wrote a small script that prints her project details in Claude Code's status line. On her wide monitor it looked fine, but in a narrow split pane the text was too long. Her workaround was a fixed character limit, which wasted space on the large screen.

The status line command, meaning the script whose output Claude Code shows as the status line, can read the terminal size from its environment. Claude Code 2.1.153 (May 28, 2026) began passing two environment variables to status line commands, `COLUMNS` and `LINES`, so that scripts can size their output to the terminal width. Marta can drop the fixed limit, read `COLUMNS` in her script, and print a shorter or longer version depending on its value.